# How to trace account-level changes for one user with the Compliance API

The activity feed at `GET /v1/compliance/activities` reports both two-step verification changes and organization membership changes. All of these activities name the affected person in `user_id`, so they can be lined up per user.

**1. Request the relevant types.** Use the `activity_types[]` filter, which cannot be combined with `exclude_activity_types[]`. The three types are `two_step_verification_method_added`, `two_step_verification_method_removed` and `claude_user_role_updated`. For example:

```
GET /v1/compliance/activities?activity_types[]=two_step_verification_method_removed
```

**2. Read the verification events.** An added or removed method always comes with three fields: `method_id`, a tagged ID such as "tsvm_..."; `user_id`, a tagged ID such as "user_01HX..."; and `method_type`.

**3. Leave room for new method types.** `method_type` is `"sms"` when codes are sent by text message, or `"unspecified"`. Further values may be added over time, so include a fallback:

```python
LABELS = {"sms": "text message codes", "unspecified": "unspecified"}

def method_label(activity):
    return LABELS.get(activity["method_type"], activity["method_type"])
```

**4. Read the role events.** One type, `claude_user_role_updated`, reports that a role was changed, that the user was added to the organization, or that the user was removed from it. It always supplies `user_email` and `user_id`.

**5. Keep the actor next to the affected user.** Every one of these activities has a required `actor`, which takes forms such as `APIActor`, `UserActor` or `UnauthenticatedUserActor`. Store it separately from `user_id`.

**6. Sort defensively.** `created_at` and `id` are optional on these activities, and `organization_id` and `organization_uuid` can be null or absent, so sorting and grouping code needs a rule for missing values.